Some product descriptions in Tobias's shop tool stop mid-sentence, yet his logs show no exception. He streams them from the Claude Messages API with the Python SDK.

A stream can end early without an error. In that case the final message's `stop_reason`, the field that says why Claude stopped, is `None`. Tobias checks it after the loop and raises his own exception, so all three failures reach the same recovery code. The `...` stands for the `model`, `max_tokens`, and `messages` arguments:

```python
import anthropic
import httpx2


class Interrupted(Exception):
    """An error this script raises itself."""


client = anthropic.Anthropic()
partial = ""

try:
    with client.messages.stream(...) as stream:
        for text in stream.text_stream:
            partial += text
        final = stream.get_final_message()
        if final.stop_reason is None:
            raise Interrupted("ended early")
except (
    anthropic.APIError,
    httpx2.TransportError,
    Interrupted,
) as error:
    print(f"\n[interrupted: {error}]")  # resume here
```

The `httpx2` library installs with SDK version 1.0 and later, and earlier versions use `httpx`. Resuming from the saved text works for text only, on Claude 4.6 and later models.